**Q: Our parser for the Zoom Probe SDK final report reads `basicInfo` and gets undefined. I suspect a field-name mismatch and was planning to pin the SDK version. Is that the right approach?**

Pinning is part of the advice, yes. The Zoom plugin's Probe SDK troubleshooting guide, in Anthropic's knowledge-work-plugins repository, treats undefined fields during final-report parsing as a report field mismatch in app code. It recommends pinning the SDK version and aligning your parser tests to that version. It also advises adding compatibility adapters for two pairs of names: `basicInfo` vs `basicInfoEntries`, and `supportedFeatures` vs `featureEntries`. The first pair matches the field you mentioned, and the second pair needs its own adapter.